**Canceling a Claude Message Batch on Google Cloud (Anthropic managed): what's the URL, and where does my workspace ID go?**

The workspace ID and the Google Cloud project both go in the URL path, on the host `claude.googleapis.com`:

```bash
curl https://claude.googleapis.com/v1/projects/$ANTHROPIC_GOOGLE_CLOUD_PROJECT/locations/global/workspaces/$ANTHROPIC_GOOGLE_CLOUD_WORKSPACE_ID/invoke/v1/messages/batches/$MESSAGE_BATCH_ID/cancel \
    -X POST \
    -H 'Content-Length: 0' \
    -H 'anthropic-version: 2026-10-21' \
    -H "Authorization: Bearer $(gcloud auth application-default print-access-token)"
```

After the project, the `global` location and the workspace comes `/invoke`, followed by the Message Batches cancel path `/v1/messages/batches/$MESSAGE_BATCH_ID/cancel`. The bearer token is the output of `gcloud auth application-default print-access-token`, and the POST has no body, hence `Content-Length: 0`. The batch can be canceled at any point before its processing ends, though in-progress requests that are non-interruptible may still complete.